**Equibles in the Claude marketplace: a short briefing**

Equibles is a plugin listed in the Claude marketplace, at claude.com/marketplace/plugins/equibles, for researching stocks with live market data. Its listing summarizes the plugin in one sentence: "Stock research on live market data: prices, options, financials, filings with line citations, earnings calls, 13F and insider ownership, screens and valuations, every figure dated and sourced."

*Scope.* The areas named in that sentence can be read in four groups. Market quotes come first, as prices and options. Company reporting follows, as financials, filings and earnings calls, and the listing specifies that filings come with line citations. Ownership data covers both 13F ownership and insider ownership. The last group is analytical work, namely screens and valuations.

*Provenance of numbers.* The closing phrase of the summary is a claim about every number the plugin provides: according to the listing, each figure carries a date and a source. The wording is "every figure", so the claim is made for the whole range of coverage and is not limited to filings.

*Connection.* Under the heading "What's included", the first item is a connector that is also named Equibles. The listing gives its destination as mcp.equibles.com. The "mcp" in that host name refers to MCP, the Model Context Protocol, through which Claude calls external tools.

The listing page offers an "Add to Claude" link.